A streaming loop that stays silent until the Claude API response finishes, then prints all its events in one burst, points to a buffering PSR-18 HTTP client underneath the Anthropic PHP SDK. Two remedies exist. One is to install Guzzle. The other is to build a PSR-18 client that can stream and give it to the SDK:

```php
use Anthropic\RequestOptions;
use GuzzleHttp\Client as GuzzleClient;

$myStreamingClient = new GuzzleClient(['stream' => true]);
$client = new Client(
    requestOptions: RequestOptions::with(streamingTransporter: $myStreamingClient),
);
```

The request option that accepts this client is `streamingTransporter`.